**How to Prepare a Python Project for SDK-Based Context Compaction**

These steps set up the environment used by the Claude Cookbook's November 24, 2025 recipe on automatic context compaction, the Anthropic Python SDK feature that compresses an agent's conversation history once token usage exceeds a threshold.

**1. Check the prerequisites.** You need Python 3.11 or higher, an Anthropic API key, and Anthropic SDK version 0.74.1 or later. A basic understanding of agentic patterns and tool calling is assumed.

**2. Install the dependencies.**

```python
%pip install -qU anthropic python-dotenv
```

**3. Store the key.** Put this line in a `.env` file:

```
ANTHROPIC_API_KEY=your_key_here
```

**4. Load the environment, pick the model and create the client.** The recipe runs on `claude-sonnet-4-6`.

```python
from dotenv import load_dotenv
load_dotenv()
MODEL = "claude-sonnet-4-6"

import anthropic
client = anthropic.Anthropic()
```

**5. Define tools.** Import `beta_tool` and place the decorator above an ordinary Python function that has a docstring:

```python
from anthropic import beta_tool

@beta_tool
def get_next_ticket() -> dict:
    """Retrieve the next unprocessed support ticket from the queue."""
    ...
```

The decorator is what makes the function accessible to Claude. It extracts the function's arguments and docstring and gives them to Claude as tool metadata.

**6. Collect the tools.** Decorated functions go into a plain Python list. The recipe's customer service agent has seven of them:

```python
tools = [
    get_next_ticket,
    classify_ticket,
    search_knowledge_base,
    set_priority,
    route_to_team,
    draft_response,
    mark_complete,
]
```

The project now has a client, a model name and a tool list, which are the pieces that the agent loop uses.